Elena inherited a trace export from a colleague who has moved to another team. She knows it sends request headers to the receiving server and hopes to read them back so she can copy the setup.

The `anthropic_beta_telemetry_destinations` data source in the public beta Anthropic Terraform provider gives her half of that. Each item has `header_names`, a list of strings with the names of the destination's registered request headers. The values are not available, because header values are write-only and are never returned.

```hcl
data "anthropic_beta_telemetry_destinations" "all" {}

output "header_names" {
  value = data.anthropic_beta_telemetry_destinations.all.items[*].header_names
}
```

The output tells Elena which headers each destination has registered. To copy the setup, she has to obtain the values from somewhere other than this data source.